Getting no thinking after omitting the `thinking` field from a Claude Messages API request is the default on Claude Sonnet 4.6, Opus 4.6, Opus 4.7 and Opus 4.8. Adaptive thinking has to be requested on these models:

```json
{"thinking": {"type": "adaptive"}}
```

An explicit `"disabled"` is valid on each too. Deprecated extended thinking, the `"enabled"` type, still runs on the two 4.6 models, but Claude Opus 4.7 and Claude Opus 4.8 answer it with a 400 error.